**Q: My recollection is that enterprise-managed auth started out as a beta you had to apply for, and that it wasn't only for Enterprise plans. Do I have that right?**

Yes, on both points. Anthropic launched enterprise-managed auth on June 18, 2026 as a beta, and it was open to customers on the Claude Team plan as well as the Claude Enterprise plan. Customers had to apply for access to get started. The feature lets admins provision MCP (Model Context Protocol) connectors for their organization through an identity provider. The beta label describes the launch period, since Anthropic later said, in an update dated August 24, 2026, that the feature was generally available.